A Claude Managed Agents session's `async_tools` setting, which lets the agent keep working while tool calls run, applies to more than one thread. It covers the primary thread, subagents and the threads of workflow runs, and their waiting calls reach the session stream as they come. Two kinds of thread fall outside it: an advisor's thread and an outcome evaluation's thread.